Writing constants for a debate-club app that follows one speaker's camera on Zoom, a student programmer needs the numbers behind the control messages and wants to know how far to trust them.

The sample code in the Zoom Plugin's RTMS connection reference (Anthropic's knowledge-work-plugins repository) sends both messages on the Zoom RTMS signaling socket, the control connection. Event subscription is msg_type 5, and selecting a participant's video is msg_type 28:

```javascript
signalingWs.send(JSON.stringify({
  msg_type: 5, // EVENT_SUBSCRIPTION
  events: [
    { event_type: 8, subscribe: true }, // PARTICIPANT_VIDEO_ON
    { event_type: 9, subscribe: true }  // PARTICIPANT_VIDEO_OFF
  ]
}));

signalingWs.send(JSON.stringify({
  msg_type: 28, // VIDEO_SUBSCRIPTION_REQ
  user_id: selectedUserId,
  subscribe: true,
  timestamp: Date.now()
}));
```

A warning accompanies these values: the March 2026 changelog did not publish the numeric values for the new message types. The student should check the protocol definitions before hard-coding them.